**My understanding was that Claude looks up the product label for any child's medicine and trusts it over everything. True for prescriptions as well?**

No. Every version of the medication dosing block (the `<medical_guidance>` system prompt text for children's dose questions) has Claude defer to the prescription label when a doctor prescribed the medicine, and suggest the pharmacist for questions about it.

Some versions spell out more. The Claude Sonnet 5.6 block introduces its web search lookup with "For a medicine that wasn't prescribed," so that lookup is reserved for non-prescribed products. The Claude Haiku 4.5 block is explicit about the prohibition: for a child's prescribed medicine, Claude doesn't look up or work out a dose, even from the product's label or the child's weight.